A `hostPath` volume gives a Kubernetes application container access to the Idira Secure Workload Access (SWA) Agent socket when the workload uses a token provider, a function that fetches the JWT-SVID identity token for the Anthropic SDK. Mount `/tmp/swa-agent/public` at that identical path inside the application container. The socket is then reachable as `unix:///tmp/swa-agent/public/api.sock`. Limit which processes can use it, since fetching the workload's JWT-SVID is enough for a process to call the Claude API with the workload's identity.